Designing a database table before any data exists, the developer of a veterinary appointment assistant needs to know which columns will hold Claude's token counts and which will hold spend.

The Usage and Cost Analytics API returns rows with one predictable layout. It is in beta, so direct requests carry `anthropic-beta: analytics-usage-cost-2026-08-24` and an `anthropic-version` header. Every row has three parts:

- The period covered, given by `starting_at` and `ending_at`.
- A `group` object, which holds every dimension (an attribute such as `model` or `workspace_id`).
- The metrics, found in `usage` on `GET /v1/organizations/analytics/usage` and in `cost` on `GET /v1/organizations/analytics/cost`.

The period and dimension columns can follow the same pattern for both endpoints, while the metric columns differ. A token total is read from `usage.total_tokens`. Spend is read from `cost.amount`, a decimal string in cents, so `"41280.000000"` means $412.80 USD.